**Our agent adds a reminder to each turn and strips it next time, and it also rewrites a status block at the end. Can we keep that behavior with preserved thinking on Claude Mythos 5.2?**

You can keep the intent, but the mechanism has to change. The Claude API's preserved-thinking check invalidates `thinking` blocks when content before them is edited, and both patterns edit content already sent. They are tier 2, meaning fixable. That tier also includes changing the tool set mid-conversation and rebuilding a same-name tool's description or schema. The remedy is an append-only approach, in which new content is added and earlier content stays as sent. For your status block, append the updated tail state as new turns instead of re-rendering the old one every turn.